An architecture firm has one internal package server for all its Ubuntu machines. Lena, the systems administrator, plans to drop a Claude Desktop build for the isolated render room next to the fonts and plotter drivers that every workstation already pulls from there.

That plan would change more machines than she intends. The build for the isolated room is the offline package of Claude Desktop on third-party (3P), the Linux `.deb` with its components built in. The connected workstations run the standard package, which fetches those components from `downloads.claude.ai`. If a device with the standard package can reach a repository that holds the offline package, `apt` replaces the standard package with the same or a newer offline version.

Lena should keep the offline package in an apt repository of its own and add that repository only to the apt sources of the render room devices.